Recording every tool failure to the console while still letting Claude respond to it is possible in the TypeScript SDK's beta tool runner. On a turn that stops with `tool_use`, obtain the results ahead of sending, skip the case where `content` is a string, and look for `tool_result` blocks whose `is_error` is set. Replacing the log line with a `throw` halts the loop instead. The results come from `await runner.generateToolResponse()`.

```typescript
for await (const message of runner) {
  if (message.stop_reason === "tool_use") {
    const results = await runner.generateToolResponse();
    if (results && typeof results.content !== "string") {
      for (const block of results.content) {
        if (block.type === "tool_result" && block.is_error) {
          console.error(`Tool error: ${JSON.stringify(block.content)}`);
        }
      }
    }
  }
}
```